**Pinning Claude Code's prompt cache lifetime to 5 minutes**

Several controls can affect how long Claude Code asks for its prompt cache to live: the `promptCacheTtl` and `subagentPromptCacheTtl` settings, and the variables `ENABLE_PROMPT_CACHING_1H`, `CLAUDE_CODE_PROMPT_CACHE_TTL` and `CLAUDE_CODE_SUBAGENT_PROMPT_CACHE_TTL`. One environment variable wins over all five and holds the lifetime at 5 minutes, including in situations that would normally get one hour. That variable is `FORCE_PROMPT_CACHING_5M`, switched on with the value `1`.